# Security posture in claude.ai: the page and its controls

Claude.ai has a page in **Organization settings** that compares an organization's Claude settings with the security controls that Anthropic recommends. It goes by two names. The sidebar item reads **Security posture**, and the page that opens carries the heading **Security Center**. The page is a reporting surface: it describes how the settings stand and never alters them.

The unit of evaluation is the control. A control is a single recommended setting or practice, with single sign-on as a typical case. Security posture works through a list of controls and assigns a result to each. Every control has a display name and an identifier, and the identifier is identical across all organizations. A control can also have a current value, `current_value`, and a recommended value, `desired_state`.

There are three kinds of control, and they differ in what decides the result.

**Automatic controls.** An automatic check compares the current value with the recommended value. That check determines the result unless an attestation is in effect. An attestation is a person's recorded statement of how the organization stands on the control. `sso_enabled` is an automatic control.

**Manual controls.** A person decides, because Anthropic cannot read the setting. This happens, for example, when the setting lives in another vendor's console. `oauth_conditional_access` is a manual control.

**Information-only controls.** Nothing decides a rating, since no recommended value exists. The control is reported and left unrated. `allowed_invite_domains` is an information-only control.